Priya manages a small render studio with a powerful Linux box that sits unused most nights. She would like an AI agent's shell commands and file edits to happen on that machine.

The Docker demo in Anthropic's claude-quickstarts repository, at `managed-agents/self-hosted-sandboxes/docker`, runs managed-agent sessions on hardware the user controls. It depends on a self-hosted environment, which acts as a work queue instead of a sandbox template. Her machine, the host, runs `ant beta:worker poll` against that environment to claim sessions. For each session it claims, the poller calls the script given to its `--on-work` flag. That script starts a short-lived Docker container whose entrypoint is `ant beta:worker run`, so every claimed session gets a container of its own.

```sh
ant beta:worker poll --on-work on-work.sh
```

In the demo, `./start.sh` builds the image and then execs this command.